A marketing coordinator comes back from a week away to find new assignments in her team's project tracker, a to-do list with dates that have passed, and notes that mention colleagues her assistant has never heard of. She wants one action that brings all of it up to date.

The `update` skill in the productivity plugin, published in Anthropic's GitHub repository anthropics/knowledge-work-plugins, is written for this. It syncs tasks and refreshes the plugin's workplace memory from the user's current activity. Its description names four uses: pulling new assignments from a project tracker into `TASKS.md` (the plugin's markdown task list), triaging stale or overdue tasks, filling memory gaps for unknown people or projects, and running a comprehensive scan to catch todos buried in chat and email. She starts it with:

```bash
/productivity:update
```